**Seeing Claude requests and tool uses inside your own traces**

A developer whose application already produces traces may want Claude calls to show up within them. The feature for this is OpenTelemetry support in the Anthropic SDK. Every request that the SDK sends can get its own span (a record of a single operation), and so can every tool use run by the SDK's tool runner. In the observability platform, those spans nest inside the traces the application already has.